Server-side fallback, meaning a refused request being passed to another model on the server, is not available in Claude Message Batches, the feature that runs many Messages API requests asynchronously. If a safety classifier declines a batch request, the result comes back with the stop reason `refusal` and no other model takes over. The developer gathers those requests and sends them to a different model, for instance by submitting a second batch.